`passWord` is the name of the meeting password parameter in Client View, the full-page mode of the Zoom Meeting SDK for Web. The W is a capital letter, a spelling that the Zoom plugin's Client View skill calls out in its overview. The field goes into the object handed to `ZoomMtg.join()`:

```javascript
ZoomMtg.join({
  signature: signature,
  meetingNumber: meetingNumber,
  userName: userName,
  passWord: passWord,
  success: (res) => console.log('Joined meeting'),
  error: (err) => console.error('Join failed:', err)
});
```